**Q: I'm tired of inviting each new hire to Claude by hand. What's the least-effort way to automate it now that we have SSO?**

Just-in-Time (JIT) provisioning is the simplest automated option for an organization with single sign-on (SSO) enabled. Go to the **User provisioning** section of your **Organization and access** settings and select "Just-in-Time (JIT)" as the provisioning mode; no additional configuration is needed.

From then on, users assigned to the Anthropic app in your Identity Provider (IdP) are provisioned automatically the first time they log in to Claude or Claude Console. By default they receive the User role. If you want roles or seat tiers assigned from IdP group membership, or automatic deprovisioning through SCIM directory sync, that takes the additional setup in the "Set up JIT or SCIM provisioning" guide.